Different members can be given different monthly usage credit limits to match their roles or individual needs on Claude Team and seat-based Enterprise plans. An Owner or Primary Owner picks "Edit limit" from the "..." menu beside a member, types an amount, and saves with "Set limit". Removing the individual cap with "Set to unlimited" does not exempt the member from limits set for the organization or the seat tier. These controls are located under Spend limits by user.